Known issues, workarounds, edge cases and the reasoning behind unusual patterns ("Why we do it this way") are what a CLAUDE.md file must record to show that gotchas and quirks are captured, which is worth 15 points. Recording none of these patterns or gotchas scores 0; minimal coverage scores 5; documenting some patterns scores 10. The CLAUDE.md Management plugin's audit skill, claude-md-improver, groups these checks in its quality rubric under the name Non-Obvious Patterns.